`claude plugin tag`, the Claude Code command that creates a plugin's release tag, reports success with a line naming the new tag. A run with `--push` for version 2.1.0 of `secrets-vault` prints both of these messages:

```text
Created tag secrets-vault--v2.1.0
Pushed to origin
```

Leave off `--push` and the second message is replaced by the `git push` command, which you then run yourself.